A museum's web developer, Lucien, gave his Claude agent a homemade tool that looks up opening hours. The server has just approved a call to it, yet nothing seems to happen, and he had assumed that approval would also produce the answer.

The next step belongs to his program. For a custom tool (`tools.custom`) of the `anthropic_beta_bedrock_agent` resource in the Anthropic Terraform provider, which defines a Managed Agents agent on Amazon Bedrock, the server evaluates the permission policy for each call. It puts the decision in `evaluated_permission` on the call's `agent.custom_tool_use` event.

When that decision is allow, the client runs the tool and sends `user.custom_tool_result`. Lucien's code therefore performs the opening-hours lookup itself and returns the outcome in that event. Since the policy defaults to `always_allow`, his client needs this path even though he never configured a policy.